# Worked example: auditing a customized Claude Code installation on a Mac

Priya installed Claude Code with the native installer on macOS and customized its updates months ago. She wants to review each change.

**The launcher.** `claude doctor` reports that the launcher `was not created by the native installer`. On macOS and Linux, the installer manages `~/.local/bin/claude` as a symlink into `~/.local/share/claude/versions/`, and Priya had swapped in her own script. Neither auto-update nor `claude update` removed it. New versions went into `versions/` while her script kept starting the version it chose. All installed versions also stayed on disk, since Claude Code can't determine which one a custom launcher depends on.

She copies the script to another folder first, because the `ln` command overwrites it. Then she lists the versions and links one, replacing `VERSION` with a number from the list:

```bash
ls ~/.local/share/claude/versions/
ln -sfn ~/.local/share/claude/versions/VERSION ~/.local/bin/claude
claude doctor
```

The launcher warning is gone, so Claude Code manages the launcher again.

**Background updates.** The `Auto-updates` line in `claude doctor` shows `disabled (set by env: DISABLE_AUTOUPDATER)` instead of `enabled`. On native and npm installations, that line confirms this entry in `settings.json`, which turns background updates off:

```json
{
  "env": {
    "DISABLE_AUTOUPDATER": "1"
  }
}
```

She keeps it deliberately.

**The minimum version.** Her settings contain `minimumVersion`, the floor below which updates won't install. Claude Code filled it in when she switched **Auto-update channel** to stable in `/config` and selected the option to stay on her current version. She switches back to latest in `/config`, and Claude Code clears the minimum.